In Anthropic's claude-for-legal repository, the `wage-hour-qa` skill of the employment-legal plugin closes its answers with a next-steps decision tree, a set of options from which the lawyer picks. The tree has five default branches: draft the relevant document ("draft the X"), escalate, get more facts, watch and wait, and something else. The skill calls these branches "a starting point, not a lock-in" and tells Claude to customize the options to what it just produced.